**Q: Surely the Fable models can read anything a Sonnet or Haiku thought? I'm promoting tough tickets from Claude Sonnet 5.5 and Claude Haiku 5.5 to Claude Fable 5.1.**

Claude Fable 5.1 can't read thinking blocks from either one, and neither can Claude Mythos 5.1. These blocks hold the reasoning from earlier turns, and preserved thinking drops unreadable ones for that request without an error. Claude Sonnet 5.5 blocks are read by Claude Fable 5.2, Mythos 5.2, Opus 5.6, Opus 5.5, Sonnet 5.6, and Sonnet 5.5, though not by Claude Haiku 5.5. Claude Haiku 5.5 blocks are read by those same models plus Haiku 5.5 itself. Blocks from both models work only in the account that produced them or a linked one.